**Order, Position, and Identity in the Compliance API Activity Feed**

The Activity Feed is the part of the Compliance API that records who did what and when in an organization. Three properties of the feed shape any program that reads it: how records are ordered, how a reader marks its place, and which fields identify the actor.

*Order.* Activities come back newest first. Two activities can carry an identical `created_at` timestamp, and in that case the activity ID decides which one comes first.

*Position.* A reader tracks its place with a cursor. To catch up, it walks pages forward using `before_id` and checks `has_more` on every response. The response in which `has_more` is `false` marks the present, and the `first_id` of that final response becomes the cursor for the next incremental read.

*Identity.* An `Activity` record can be matched to data in a SIEM (a security information and event management system) on five fields:

- `actor.user_id`
- `actor.email_address`
- `actor.ip_address`
- `actor.user_agent`
- `created_at`

The first four describe the actor, and the last places the event in time.

These records describe resource events, such as a chat being created or a file being uploaded. They contain no prompt text and no response text, so a SIEM join can show that a user started a chat but cannot show what was said in it. For Claude Console workloads, and for Claude API workloads authenticated with an API key, the rest of the Compliance API offers no general route to message content either. The single exception is a flagged message that the Safety Cases API returns.